Matching a Google token settles who gets in; a Claude Platform federation rule also has to say which issuer it belongs to, which Anthropic service account it targets, and which workspace, scope and token lifetime apply. Anthropic's Google Cloud example for Workload Identity Federation uses the `workspace:developer` scope and a lifetime of 600 seconds. Shown without its `match` block, that rule is `gcp-inference-worker`:

```json
{
  "name": "gcp-inference-worker",
  "issuer_id": "fdis_...",
  "target": {
    "type": "service_account",
    "service_account_id": "svac_..."
  },
  "workspace_id": "wrkspc_...",
  "oauth_scope": "workspace:developer",
  "token_lifetime_seconds": 600
}
```